Section's board-preparation experiment of August 2023, in which its leaders had AI platforms role-play as a board member, changed how the company saw AI's role in business. COO Taylor Malmsheimer said in Anthropic's case study that most use cases shared internally before then came from the operations team and amounted to "automated this process that took me forever." Afterward, Section's leaders saw AI as a strategic thought partner in developing intellectual property (IP), in thinking and in preparation.